**Case study: a translation service with freelancers and agencies as customers**

Lindqvist Translate, an imagined service built on the Claude API, sells subscriptions to two kinds of buyer: independent translators and translation agencies. Since it offers Claude in a product to people outside the company, it is the kind of business that Claude Platform user profiles are meant for, as gateways, routers and resellers also are.

**The exposure.** Every subscriber's request reached Anthropic under Lindqvist's organization. Anthropic runs automated safety classifiers over API traffic, so a single subscriber could trigger an enforcement action against the entire organization, with consequences for subscribers who had done nothing.

**The mapping.** A user profile stands for one end customer, and that customer may be a person or a company. Lindqvist therefore gave each freelancer a profile and each agency a profile. It created each one once. Anthropic returned an opaque ID beginning with `uprof_`, which holds none of the details Lindqvist had supplied, and the service stored that ID with the subscriber's account. From then on it sent the ID on every request made for that subscriber.

**The effect on enforcement.** If one agency's requests now lead to a safety restriction or ban, the action can apply to that agency's profile instead of the whole organization. When it does, the requests of the freelancers and the other agencies are unaffected. The wording is "can apply", so Lindqvist describes this internally as a possible narrower scope and makes no guarantee of it.

**The effect on invoices.** There was none. User profiles on their own change neither billing nor pricing. If Lindqvist later uses Linked billing, the same profiles would be how it identifies the customer to bill.